# Code review: a script that promotes a service account

A teammate submitted this call to Update Service Account Workspace Member, part of the Claude API's beta organization API. The pull request says that `ANTHROPIC_API_KEY` holds an Admin API key.

```bash
curl https://api.anthropic.com/v1/organizations/workspaces/$SERVICE_ACCOUNT_ID/service_accounts/$WORKSPACE_ID \
    -H 'Content-Type: application/json' \
    -H 'anthropic-version: 2026-10-21' \
    -H "Authorization: Bearer $ANTHROPIC_API_KEY" \
    -d '{"workspace_role": "workspace_admin"}'
```

**Blocking: the IDs are swapped.** The endpoint has two string path parameters. `workspace_id`, the ID of the workspace, follows `/workspaces/`. `service_account_id`, the ID of the service account, follows `/service_accounts/`.

**Blocking: the credential is the wrong kind.** Admin API keys are not accepted here. The bearer token has to be an OAuth access token with the `org:admin` scope, which comes from `ant auth login --scope org:admin` or a workload identity federation rule. The variable can keep its name as long as it holds that token.

**Fine as written: the version header.** `anthropic-version` is an optional string header, so sending it is allowed. The endpoint's other optional header, `anthropic-beta`, is an array of `AnthropicBeta` values and can be left out.

**Fine as written: the body.** `"workspace_admin"` is one of the allowed `workspace_role` values.

Here is the corrected call, with an `org:admin` OAuth token in the variable:

```bash
curl https://api.anthropic.com/v1/organizations/workspaces/$WORKSPACE_ID/service_accounts/$SERVICE_ACCOUNT_ID \
    -H 'Content-Type: application/json' \
    -H 'anthropic-version: 2026-10-21' \
    -H "Authorization: Bearer $ANTHROPIC_API_KEY" \
    -d '{"workspace_role": "workspace_admin"}'
```